A legal summary from Claude should be boiled down to the essentials yet still retain every important detail, and evaluators call that quality conciseness. When Claude summarizes many documents, such as a batch of sublease agreements, each summary should also be organized and approached like the others, which is the quality named consistency. Teams can use both as success criteria when assessing legal summarization.